**Finish setup as the source of an updated Terraform file**

**Finish setup** in the Claude Console supplies the current Terraform file when **Test setup** or the Admin API activate request says your Google Cloud bucket comes from an earlier setup template. For customer-owned storage in Enterprise Frontier Safeguards (beta):

1. Add any new Anthropic accounts wherever you listed them.
2. Click **Finish setup**, enter the project ID, and save the file over the old one.
3. Run `terraform init`, then your apply command with unchanged values.
4. After 10 minutes, test or activate again.

Answer `no` and contact your Anthropic account team if the plan fails or would destroy or replace anything.